**Where will the new plugin live?**

A freelance translator wants to package her terminology-checking routine so Claude Code can reuse it across client jobs. She keeps a tidy projects folder and worries that a tool will create directories wherever it likes.

The `/plugin-dev:create-plugin` command, part of the plugin-dev plugin for Claude Code, covers this in Phase 4, Plugin Structure Creation. It tells Claude to determine a plugin name that is descriptive and in kebab-case, meaning lowercase words joined by hyphens. It then tells Claude to ask her directly: "Where should I create the plugin?"

Claude is to offer three options:

- the current directory
- `../new-plugin-name`, a new folder beside the current one
- a custom path

Choosing the location comes before the step that creates the directory structure, so she picks the place before any folders are made.